An oral historian has two jobs for the developer who helps her museum. She wants a ten-minute interview clip transcribed right now, and she wants several hundred archived tapes, some running past three hours, transcribed over time.

Zoom Scribe has a mode for each, according to the Scribe runbook in the partner-built Zoom plugin for Claude. Fast mode handles one short file and gives an immediate JSON response. Its current limits from the API spec are a maximum file size of `100 MB` and a maximum duration of `2 hours`, so the clip fits as long as the file stays within the size limit. Batch mode is for many files, long recordings or archive-style processing. The tapes go there on all three counts, and the three-hour ones exceed fast mode's duration limit in any case.